**HTTP (REST API) MCP servers in Claude Code plugins**

An HTTP server, also labelled REST API, is a RESTful Model Context Protocol (MCP) server that a Claude Code plugin reaches with standard HTTP requests. The plugin-dev mcp-integration reference shows a basic entry with `type` set to `http` and a `url`:

```json
{
  "api": {
    "type": "http",
    "url": "https://api.example.com/mcp"
  }
}
```

Authentication is added through a `headers` object, for example `"Authorization": "Bearer ${API_TOKEN}"`.